**`CacheControl::ephemeral()` takes no arguments, so I figured the cache lifetime can't be changed from Rust. True?**

It can be changed, using a different constructor. For a 1-hour TTL (time to live) on the prompt cache in the Claude API Rust SDK (the `anthropic` crate, in beta), build a `CacheControlEphemeral`, set its `ttl` to `CacheControlEphemeralTtl::OneHour`, and pass it as the cache control in place of `CacheControl::ephemeral()`:

```rust
let system = TextBlockParam::new(long_system_prompt)
    .cache_control(CacheControlEphemeral::new().ttl(CacheControlEphemeralTtl::OneHour));
let message = client.messages().create(params.system([system])).await?;
```

This example puts the breakpoint on a long system prompt, with `params` being a `MessageCreateParams`. Only the argument to `cache_control` differs from the usual version, and the rest of the request stays the same.